Something that happened 20 seconds ago may not show up in a query yet, while something recorded five years ago still falls inside retention. Both observations follow from how Anthropic's Compliance API handles the Activity Feed: up to 1 minute passes before an activity is queryable, and retention lasts 6 years. Expect a possibly longer wait for Security posture activities, which can exceed the 1-minute figure.